The CrowdStrike Falcon Foundry plugin lets Claude produce three kinds of app components, each in specific languages or frameworks. Falcon Fusion SOAR workflows are created in YAML. Serverless functions are written in either Go or Python. UI pages are built in React or Vue and use the Falcon Shoelace design system.